Aisha, a QA analyst, picks an older conversation in the Claude Code VS Code extension. The chat panel starts loading it and then locks up. On a colleague's machine, the same kind of failure appears as a `Something went wrong` message while the conversation loads.

Both symptoms have the same fix. Open the Command Palette with `Cmd+Shift+P` on Mac or `Ctrl+Shift+P` on Windows and Linux, then run **Developer: Reload Window**.

What follows depends on the extension version. On VS Code extension version 2.1.301 or later, a new chat opens after the conversation fails to load twice. If Aisha is on such a version and the conversation fails a second time, she will find herself in a new chat.